**Q: We dropped the oldest thinking block for several turns to save space. Now there's room again. Can we restore it?**

Don't. Under preserved thinking on the Claude API, a `thinking` block's `signature` records the conversation and the previous thinking block, and replayed blocks are verified on that basis. Putting a removed block back invalidates the blocks that were produced while it was gone, so all the reasoning from those intervening turns would stop verifying. Treat removal as permanent for that conversation.

A related mistake is cutting from the middle: with blocks 1 through 5, deleting block 3 invalidates 4 and 5. Safe removals take blocks from the start (oldest first), from the end, or take all of them, leaving an unbroken run.